**Q: I'm writing a frontend for a commerce-agents backend. I believe my client can skip any event type it doesn't recognize. True? And where are the events listed?**

True: in anthropics/commerce-agents a host ignores event types it does not know. The event list is the docstring of `commerce_common/streaming.py`, and `to_sse` frames each event. Four of the events carry display and state data:

- `ui` carries one enriched component, meaning a component with its server-side facts joined in.
- `ui_partial` carries the same component while its call is still streaming.
- `cart_update` carries the whole cart after a cart write.
- `change_update` carries a change record after it moved.